Two engineers at an online chess coaching startup disagreed about how much interface work their lesson calls would need. Henrik expected to design every screen himself. Priya thought they could begin with something ready-made and adjust it.

Each was describing a different Zoom product. The Zoom plugin's `build-zoom-meeting-sdk-app` skill draws the line this way: "Unlike Video SDK where you build the UI from scratch, Meeting SDK uses Zoom's UI as the base with customization on top."

Priya's plan matches the Zoom Meeting SDK, where the team starts from Zoom's own interface and customizes it. On the web, that interface comes either as Component View, embedded in a div, or as the full-page Client View. Henrik's plan matches the Zoom Video SDK, in which the developer creates the whole UI. The team's choice depends on whether they want Zoom's interface as a starting point.